Claude Opus 4.7 and later models belong to the high-resolution image tier, and that group includes every model that supports the computer use toolset `computer_toolset_20260801`. They accept an image of up to 2,576 pixels on the long edge and 4,784 visual tokens in total, which is approximately 3.75 megapixels. Visual tokens are counted as `⌈width / 28⌉ × ⌈height / 28⌉`, with each division rounded up. Screenshots for these models should be sized against the visual-token limit and not against a total pixel count.